Pine Labs One is a connector for Claude, listed in the Claude plugin marketplace under the spelling "Pinelabs one". It links Claude to a merchant's authenticated Pine Labs account. According to its listing, a merchant uses it to view transactions, settlements, stores, POS support and PineAI workflows from a Pine Labs One merchant account.